`max` is the top effort level on Claude Fable 5.2, where effort sets how much the model thinks and spends. It serves two purposes: measuring the model's ceiling, and handling the rare task where time and tokens don't matter. Open-ended problems such as scientific discovery and mathematics are its most reasonable use. Turns at `max` are slow and consume many more tokens than turns at `xhigh`.